**Can I update only the storage setting on a Google-managed project and skip the encryption key part?**

Yes. An update to a Google-managed project's data controls, made through the Claude API's beta endpoint `POST /v1/organizations/providers/google/projects/{project_number}/data_controls`, sends `cmek`, `storage`, or both. The `cmek` field carries the customer-managed encryption key control, and the `storage` field carries the customer-owned storage control. Whichever one you leave out stays as it is, so a request containing only `storage` does not touch the key control, and a request containing only `cmek` does not touch storage. The corresponding types are `BetaGoogleManagedProjectCMEKControlParams` and `BetaGoogleManagedProjectStorageControlParams`.